`helm upgrade` can report a failure after you restore self-hosted Claude Managed Agents on Kubernetes, even while the servers show as ready. The cause to check is an environment key. Once the servers have started, a Job compares each environment's key with the database. The restored database has no record of a key that was created later than the backup, and that makes the Job fail. In that case, the environment key needs replacing.